**How do I get access to the self-hosted version of Claude Managed Agents?**

*We'd like to run Claude Managed Agents on our own infrastructure. Who do I ask?*

Contact your Anthropic account team. Access to self-hosted Claude Managed Agents is requested through them. Before you do, check whether you already belong to a Claude Console organization that has access. If you do, sign in to the Claude Console at https://platform.claude.com, switch to that organization, and reload the self-hosted documentation page you were trying to read. If none of your organizations has access, the account team is the route for making the request.